Priya is loading Claude export records into a spreadsheet that groups them by where each file went. Some rows have no file identifier, and she suspects data loss.

The records are `claude_file_exported` activities from the Compliance API activity feed (`GET /v1/compliance/activities`). For grouping, she uses `export_destination`, which takes one of four values: "connector", "device", "google_drive" or "unspecified". The missing identifiers are expected. `claude_file_id` is given only when the file has a stored file record, and files that exist only inside a session have no file ID. Likewise, `claude_chat_id` names the chat conversation only if the export originated in a chat. Her import should treat both fields as optional and nullable instead of rejecting rows that lack them.